Workspace User is the playground-only role among the five workspace roles on Claude Platform. The other four are Workspace Limited Developer, Workspace Developer, Workspace Admin, and Workspace Billing. Both developer roles can create and manage API keys and use the API, although the Limited Developer has some limits in the Claude Console. Roles are held per workspace, so a member's role in one workspace can differ from their role in another.